**`setup renew-cert` and its log output**

`setup renew-cert` renews the server certificate that the setup component issued for a Claude Enterprise MCP tunnel on Docker Compose. Run it in the deployment directory of the first host, never on an added host:

```bash
docker compose run --rm -T setup renew-cert --output=dir:/data --renew-before=720h
```

Success is logged as `certificate renewal completed successfully`. When more than 30 days of validity remain, the log reads `not yet due for renewal; skipping`.